A paralegal at an architecture practice opens Word, finds the AI add-in, and tries to sign in with her company's organization. It doesn't work. A developer down the hall has the same trouble in his terminal. Both write to Tomás, the admin.

The cause can be a default. With the Enterprise Admin Console, signing in to the organization from Claude Code or from the Claude for Microsoft 365 add-in is off until an admin turns it on. Since the beta announced in Anthropic's changelog on November 20, 2026, admins can turn on sign-in for Claude Code and for the Claude for Microsoft 365 add-ins in the same console they use for Claude Desktop. Tomás opens that console and turns on sign-in for those products. This setup is for organizations that Anthropic has set up on the console.